**The browser carries the code, the server receives the token**

In Sign in with Claude (beta), what travels through the user's browser is a single-use code with a 5-minute life. The ID token takes another route and never passes through the browser. Once the callback's `state`, `iss` and `error` checks are clear, the back end should redeem the code without delay, adding the PKCE code verifier that it saved earlier and, for apps that authenticate this way, its client assertion (a JWT from its identity provider). The reply contains the ID token. This request goes to the token endpoint, `https://auth.claude.com/v1/oauth/token`.